**I heard Enterprise Managed Auth only works with Okta, so I was going to restrict the issuer field to Okta domains. Any problem with that?**

Don't restrict it. It's true that identity provider-issued assertions, the signed JWTs that a customer's identity provider creates for Claude to exchange at your authorization server, work with Okta today. Even so, a connector that accepts them should be built for any identity provider.

Let the administrators of each workspace, meaning the customer's tenant in your product, register their own issuer URL, and don't limit the field to Okta domains. Issuer URLs can also include a path, so your form and its validation need to accept more than a bare hostname. Enterprise Managed Auth is available on Claude Team and Enterprise plans.